# House rules for Claude Files API calls in our Ruby codebase

These conventions cover code that uses `client.files` in the Anthropic Ruby SDK (1.64.0 or later). Each rule gives its reason.

## 1. A string is content, never a location

`client.files.upload` treats a plain `String` as the body of the file. Anyone who means "the file at this path" wraps the path in a `Pathname`:

```ruby
require "pathname"

part = Anthropic::FilePart.new(Pathname("report.pdf"), content_type: "application/pdf")
client.files.upload(file: part)
```

## 2. Name whatever comes from memory

Text assembled at run time can be uploaded directly from the variable that holds it. Give it a name with `filename:` and a MIME type with `content_type:`:

```ruby
client.files.upload(
  file: Anthropic::FilePart.new(content, filename: "notes.txt", content_type: "text/plain")
)
```

Here the string behaviour from rule 1 is exactly what is wanted, because `content` is the data.

## 3. Our code picks the destination of a download

When Claude has generated a file and the application needs it locally, fetch it by ID, call `read` on the result and write it in binary mode:

```ruby
path = "output/generated.bin"
File.binwrite(path, client.files.download(file_id).read)
```

The value of `path` is set by the application. The name attached to the remote file is not used as the destination.

## 4. Walk listings with the paging helper

Stored files are enumerated with `client.files.list`. Code that steps through the results pairs that call with `auto_paging_each`, the SDK's iteration helper for the listing, rather than building its own loop for the purpose.